**Does Anthropic keep a copy of an upload while my security server is still deciding?**

*I'd assumed Inference hooks only look at chat transcripts, so an attachment would already be saved by the time we heard about it.*

That assumption misses file frames. Inference hooks, available only to Claude Enterprise organizations, can consult your AI security server (the HTTPS service that returns allow or deny verdicts) about an upload. When a member uploads a file that a file check covers, Anthropic sends a request called a file frame before the file is stored and before it reaches Claude. Your one verdict settles that upload.

Two conditions apply. File checks are in beta, and your organization receives file frames only while **Check files** is turned on.